No follow-up message from the agent can reach these threads, and the server archives every one of them by the time its run ends. That is the opposite of subagent threads in Claude Managed Agents (beta), which stay available until you archive them. In these runs, a program passes context and results between agents with no direct involvement from Claude, so the session's main thread can answer the user and report on the progress of one run or several. Such threads belong to a dynamic workflow.